Yuki, a university IT administrator, wants to stop visiting researchers from using Cowork. They already belong to the broad Research group, whose custom role grants Cowork, so she also adds them to a Visitors group whose custom role has Cowork off. They can still use it.

This is how Claude Enterprise combines groups. When a member belongs to more than one group, their permissions are the union of every group's role. If any group grants a capability, the member has it, and a narrower group cannot remove what a broader one grants. Because Research grants Cowork, the Visitors role takes nothing away. To predict what someone can do, Yuki adds up the grants from all of that person's groups. To restrict the visitors, she has to keep them out of Research and leave them in Visitors only.